**Picking a key for a nightly connector report**

Aisha, a platform engineer at a university on Claude Enterprise, is setting up a nightly job that records which remote MCP servers the organization has added. She holds several keys and needs to know which one will work.

The job calls List Connectors (`GET /v1/organizations/connectors`) in the Connectors API, a beta limited to Claude Enterprise organizations that requires the header `anthropic-beta: ce-connectors-2026-09-16`. It accepts two kinds of credential:

- an Admin API key with the `read:connectors` scope or the `read:org_audit` scope;
- a Compliance Access Key with the `read:compliance_org_data` scope.

The second option has a condition: `read:compliance_org_data` is accepted only while the Compliance API is enabled. Aisha's university has not enabled the Compliance API, so she uses an Admin API key carrying `read:connectors` and sends it in the `Authorization: Bearer` header.